**`sudo xcodebuild -license accept` and Claude Science on macOS**

This Terminal command accepts the Xcode license, which fixes one failure in the Claude Science desktop app (closed; Claude Science is now in Claude):

```bash
sudo xcodebuild -license accept
```

macOS won't run the Python that comes with Apple's developer tools until that license is accepted. As a result, some of Claude's tools can't start and the error mentions the Xcode license, usually right after an Xcode update. Opening Xcode and agreeing to the license with an administrator account has the same effect. Afterward, ask Claude to try again.